**Q: My parser loops over `content` in web search results from the Claude Messages API, and it occasionally breaks. Isn't that field always a list?**

It isn't. In a beta Messages API response (`POST /v1/messages`), the `web_search_tool_result` content block holds its outcome in `content`, and that field has two shapes: an array of `web_search_result` blocks, or a single `web_search_tool_result_error` object. Check which one you received before you iterate. This Python works on the block parsed from JSON into a dict:

```python
def read_search(block):
    content = block["content"]
    if isinstance(content, list):
        return [r["url"] for r in content]
    raise RuntimeError(content["error_code"])
```

Besides `content`, the block has a `tool_use_id` string and a `caller` field. Because `caller` is optional, your code should not assume that it is present.